The data layer protocol of the Model Context Protocol (MCP) describes how MCP servers, the programs that serve context data, can provide context to an AI application. Most developers will likely find it the most useful part of the MCP architecture to learn. The reason is that the MCP SDKs, which implement the protocol in different programming languages, abstract away many other concerns.